**Q: I'm reading the `create_calendar_event` example for Claude and I figured every field under `properties` has to be filled in. So is a guest list needed for each event?**

No. Listing a field under `properties` defines it, and only the names in `required` are mandatory. The tool comes from the Claude tutorial "Build a tool-using agent", and its `input_schema` (the JSON Schema for the tool's arguments) has `"type": "object"` at the top level with five properties: `title`, `start`, `end`, `attendees` and `recurrence`. The mandatory list names three of them:

```python
"required": ["title", "start", "end"],
```

That leaves `attendees` and `recurrence` optional, so an input with a title, a start time and an end time satisfies the schema.